Ben's automated job connects to a single MCP server and then runs a long list of commands against it with no terminal attached. He is tired of typing the connection's name on every line of the script.

The experimental `mcpdo` client, shipped in `@modelcontextprotocol/inspector`, picks a named connection with the `@name` shorthand or the `--connection` flag. Setting the environment variable `MCP_ALLOW_DEFAULT_CONNECTION` to `1` lets a command without either one use the most recently used connection, even when stdin is not a TTY.

```bash
export MCP_ALLOW_DEFAULT_CONNECTION=1
mcpdo connect my-server
mcpdo tools/list
mcpdo tools/call echo message:=hi
```

By default every shell running `mcpdo` shares one daemon and its connections. If Ben wants the job's connections kept apart from those in his other terminals, `eval "$(mcpdo private)"` gives its shell a separate daemon.